**Q: Setting up customer-owned storage for Enterprise Frontier Safeguards on Google Cloud Storage. If one of our org policies needs editing, what role does that take?**

It takes `roles/orgpolicy.policyAdmin`, granted on the Google Cloud organization rather than on a project. Enterprise Frontier Safeguards (EFS, in beta) can keep a workspace's Sealed Safety Data in a Cloud Storage bucket in your own cloud account, and the first part of that setup is checking your Google Cloud organization policies. Project Owner doesn't include `roles/orgpolicy.policyAdmin`, so owning the bucket's project won't let you change a policy. Before you begin, find out who holds that role on the organization, or have it granted to the person doing the setup.